A backend lead added a step to his team's LLM gateway, the proxy between Claude Code and the API, that shortens tool descriptions and trims old messages as a conversation grows. Since then the logs show `400` responses saying a block is `bound to a different conversation`.

His gateway can be the cause. That rejection comes from the API's preserved thinking check, which fails when `system`, `tools`, or earlier `messages` content differs from the request that produced the thinking. A gateway that rewrites any of that content can trigger the failure itself. Claude Code recovers by removing earlier thinking blocks, retrying, and leaving them out of every later request, while new responses still include thinking. To remove this cause, he should drop the rewriting step and pass `system`, `tools` and earlier `messages` through unchanged.